**Worked example: read-only Google Drive for a Claude Team organization**

An Owner on a Team plan wants Claude to find and read Google Drive files for colleagues without creating or editing documents. Connecting a service permits Claude to access and potentially modify data there according to the account's permissions, so a connector with write tools needs an explicit limit. Action restrictions, available to Owners on Team and Enterprise plans, provide it.

**Step 1.** The Owner selects the Google Drive connector and opens its Tools tab. No tools are listed, so she connects Google Drive to her own account first and returns.

**Step 2.** The permissions now appear grouped by type, such as read-only tools and write/delete tools. Each category, or each individual permission, takes one of three values: Always allow, Always ask (formerly named Needs approval) or Blocked.

**Step 3.** She sets read-only tools to Always allow and write/delete tools to Blocked.

**Results**

- Priya, who can edit a planning document in Google Drive, asks Claude to change it. Claude can't, and Priya has no way to override the restriction, because it applies org-wide.
- Tom asks Claude to summarize a file that was never shared with him. The connector can't reach it, since Claude inherits Tom's own Google Drive permissions.
- If the Owner later allowed write tools, Tom still couldn't edit a file on which he has only view rights. Restrictions in Claude narrow access and never add to what the service itself permits.

Tom's first outcome could differ with a custom connector that uses a shared credential, because such a connector reaches everything that credential can access.